**In the Claude platform's Tunnels API, I'm guessing a single certificate is addressed by both the tunnel ID and the certificate ID, and that archiving it follows the same `/archive` pattern as tunnels. Correct?**

Yes on both counts. Get Tunnel Certificate is `GET /v1/tunnels/{tunnel_id}/certificates/{certificate_id}`, so the path names the tunnel first and then the certificate. Archive Tunnel Certificate appends `/archive` to that path and uses POST, just as a tunnel is archived with `POST /v1/tunnels/{tunnel_id}/archive`. These endpoints are in research preview, require the `anthropic-beta: mcp-tunnels-2026-06-22` header and may change without a deprecation period.

```
GET  /v1/tunnels/{tunnel_id}/certificates/{certificate_id}
POST /v1/tunnels/{tunnel_id}/certificates/{certificate_id}/archive
```